**Q: I've got the customer page loading the Zoom Cobrowse SDK script. I assume the agent dashboard loads the same script?**

Not in the example from the partner-built Zoom plugin's customer support co-browsing guide (repository `anthropics/knowledge-work-plugins`). The agent side of a Zoom Cobrowse session is embedded as an iframe. After the agent portal fetches an agent token from the app's `/cobrowse-token` endpoint, it points the iframe at Zoom's desk template and passes that token as the `access_token` query parameter:

```javascript
const iframe = document.getElementById("cobrowse-frame");
iframe.src = `https://us01-zcb.zoom.us/sdkapi/zcb/frame-templates/desk?access_token=${token}`;
```

The token here is the agent's, requested with `role: 2`. In the example portal the iframe sits in a dashboard below a block that shows the case number and customer name.